**Is Bradley Axen a front-end developer? I saw he works in Square's web front end.**

He isn't one by trade. Axen, Head of AI Capabilities at Block, the company that builds Square for sellers, said in an interview with Anthropic published October 8, 2026, that he has a bunch of local skills on his laptop, and those skills make it possible for him to work in the Square web front end. He used this as an example of knowledge held at the individual level, and he argued that an organization matures when such context is remembered at a system level instead.